Claude Code sessions accumulate irrelevant context over time, according to Anthropic's guide "Using CLAUDE.md files: Customizing Claude Code for your codebase" (November 25, 2025). File contents from earlier tasks, command outputs that no longer matter and tangential conversations fill Claude's context window. The guide says that as the signal-to-noise ratio drops, Claude struggles to maintain focus on the current task, and it recommends `/clear` between distinct tasks as the fix.